A verdict of "Proceed", "Proceed with conditions" or "Requires further review" tells a reader at once where an initiative stands. Beneath that Summary, the report sets out Applicable Regulations and Policies, a Requirements table with a Met / Not Met / Unknown status, a Risk Areas table pairing High/Med/Low severity with mitigation, prioritized Recommended Actions, Approvals Needed, and Further Review Recommended for points that call for outside counsel or a specialist. This layout is the output template of `/compliance-check`, a skill in Anthropic's legal plugin for in-house teams.